**Q: My desktop harness has no zoom implementation yet. With Claude's computer toolset, is zoom opt-in, or do I need to block it somehow?**

It is on unless you turn it off. The Claude API's computer toolset, `computer_toolset_20260801`, bundles 17 member tools, which are the individual actions Claude can call. All 17 are enabled by default, and `zoom` is no exception.

To disable a member, add the optional `configs` map to the toolset's entry in `tools`, keyed by the member's name:

```json
{
  "type": "computer_toolset_20260801",
  "configs": {"zoom": {"enabled": false}}
}
```

With this entry, `zoom` is off and the other 16 members stay on. If you omit `configs` entirely, Claude has the full set available.